On Monday morning, Devon, a marketing lead, goes looking for the campaign project that his former teammate Alice kept in Claude. Alice was removed from the company's Claude Enterprise organization last week. Devon remembers seeing the project on her screen, yet he can't open it.

The likely explanation is the project's visibility setting. In a Claude Team or Enterprise organization, once a member has been removed, other members cannot access any project of theirs whose visibility was set to private. If Alice never shared the campaign project, it is closed to Devon.

The material is still reachable by a different route. A removed user's data is included in data exports run by the organization's Primary Owner, so Devon can ask that person. On Enterprise, any configured custom data retention settings still apply to the data.